A project coordinator has written up a job on her team's Notion board and wants to know what makes the AI begin and how it learns the background. In the workflow Notion built on Claude Managed Agents, described in Anthropic's case study, the trigger is the task's position on the board. The team creates a task and moves it to "ready to start." Notion then invokes a Claude session. Background comes from the workspace: Claude picks up context from connected pages, design systems, API docs and product requirements documents, and after that it gets to work. For the coordinator, the sequence is to create the task, move it to "ready to start," and let the session draw on the connected material, such as the product requirements document for her project.